"Site scope travels with the payload" is the seventh rule for handoff contracts in Claude for Manufacturing, a plugin in anthropics/claude-plugins-official. It means that every contract, the data one skill passes to another, carries the site it belongs to. Shift boundaries, vocabulary and capability are all scoped to a site. A payload that loses its site can end up read against another plant's configuration, which is the failure that the onboarding skill's `reference/config-profile.md` is structured to prevent.